The `run` step in the Claude Managed Agents (beta) TypeScript reference loop executes a custom tool through the developer's `callTool` function and reports the outcome in a `user.custom_tool_result` event. A thrown error becomes `Tool failed: ${error}` with `is_error: true`, and an empty string becomes "(no output)".

```typescript
try {
  text = await callTool(call.name, call.input, signal);
} catch (error) {
  text = `Tool failed: ${error}`;
  isError = true;
}
await send(
  {
    type: "user.custom_tool_result",
    custom_tool_use_id: call.id,
    content: [{ type: "text", text: text || "(no output)" }],
    is_error: isError
  },
  signal
);
```